`workflows.max_agents_per_run` sets the number of agents that each new workflow run can start on a self-hosted Claude Managed Agents server. A workflow run is the background execution of a script that an agent writes under dynamic workflows, which are in beta. By default, one run can start 1,000 agents. Lower the value in the settings file and apply the change to get smaller runs.